**Four handling rules for capture files**

Capture files, the recorded Claude API request bodies used to diagnose preserved thinking on models like Claude Sonnet 5.5, contain real end-user conversations. Four rules apply to them:

- Store them outside the repository, or have version control ignore them.
- Never commit them, nor any eval set derived from them.
- Run the diagnostic scripts on a machine that may hold the data.
- Delete them when the work ends.